**We scoped a move to 2.x of Anthropic's Python SDK, then management decided to hold at 1.x for now. We're on 0.x today. Which procedure do we follow?**

Follow the 0.x to 1.x SDK upgrade and drop the 2.x plan. The two are different jobs. Reaching `anthropic` 2.x counts as an API version migration: 2.x sends Claude API version `2026-10-21`, whereas 1.x sends `2023-06-01`. The 0.x to 1.x upgrade ends at 1.x and covers mostly mechanical edits, the switch from `httpx` to `httpx2`, removed deprecated surface and a Python 3.10 minimum.

Any project that settles on 1.x belongs on that SDK upgrade path, even if it began by evaluating 2.x. Should you adopt 2.x later, run it as its own migration.